**Q: I've used LinkedIn automation tools before. Is Taplio's Claude plugin another hidden-browser scraper that wants my session cookie?**

Taplio says it is not. Its listing on the Claude marketplace states that the plugin runs on your own Taplio account, connected to your LinkedIn, and that it "is not a scraper driving a hidden browser." Taplio also states that there is nothing to install and nothing to host, and that no cookie or password is shared. What you do need is a Taplio account on a plan that includes API access, with your LinkedIn connected to that account.